LlamaParse, available as a plugin in the Claude marketplace, is described in its listing as especially helpful for documents with complex page layouts. The examples given are pages with multiple columns and pages with nested sections. The listing's reasoning is that such documents "need dedicated layout parsing, not just text extraction", and it names them as one of three kinds of document where LlamaParse helps most.